The quality test in a measured latency search cuts both ways. The search compares speed changes to a Claude workload on an eval, including configurations, which are combinations of model, effort and thinking. When a configuration's point estimate falls within the noise of the quality bar, it gets another pass over the tasks before it is called a success or a failure. Noise here is the gap between two runs of the current setup. A configuration still inside the noise after the extra pass is reported as undecided.